**`stop_reason: "max_tokens"` in the MCP tutorial client**

`max_tokens`, as a `stop_reason` in an Anthropic Messages API response, means that Claude's reply was cut off. The chatbot from the "Build an MCP client" tutorial (Model Context Protocol docs, 2026-07-28) handles it in three ways: it shows whatever text arrived, it states that the text is incomplete, and it leaves the reply out of the stored conversation. In the TypeScript version, the text blocks are collected first, and the loop then exits before anything is appended to the history:

```typescript
if (response.stop_reason === "max_tokens") {
  finalText.push("[Reply cut off at the max_tokens limit]");
  break;
}
```